Gabriel has just finished writing an add-on for Claude Code in a folder on his laptop. He wants to see it running right away, straight from that folder.

Claude Code loads a local mod, a plugin with a manifest, a `hooks.json` and a code file, through the `--plugin-dir` flag. From his shell, Gabriel starts Claude Code and points the flag at the mod's directory:

```bash
claude --plugin-dir ./hello-tabs
```

The next step happens at the Claude Code prompt, not in the shell. There he runs the command his mod registers, in this case `/hello-tabs`, and the mod's pane opens. To check that values his mod saved survive a restart, he exits the session, launches Claude Code again with the same `claude --plugin-dir ./hello-tabs` command, and runs `/hello-tabs` once more at the prompt.